Hiro wrote a contract-review skill and wonders where colleagues use it: in chat, at the command line, or inside their Office documents. He has been polling each department by email.

One call to the Claude API's Get Skill Usage endpoint, `GET /v1/organizations/analytics/skills`, shows this. Each row splits the skill's usage by product surface into nested objects:

- `chat_metrics`
- `claude_code_metrics`
- `cowork_metrics`
- `office_metrics`
- `chat_cowork_unified_metrics`

The last one covers use while members had Chat and Cowork unified (Cowork's features inside claude.ai chat) turned on. Where Chat and Cowork unified is not available, `chat_cowork_unified_metrics` is left out of the response entirely, so Hiro's code should handle the key being absent. The endpoint needs a Claude Enterprise plan and a `read:analytics` key.